Extended thinking and adaptive thinking are documented on two different Claude Platform pages. The extended thinking page, `https://platform.claude.com/docs/en/build-with-claude/extended-thinking.md`, covers that feature's parameters and the requirements for `budget_tokens`. The adaptive thinking page, `https://platform.claude.com/docs/en/build-with-claude/adaptive-thinking.md`, covers setup, effort levels and usage examples for Claude Opus 5.6. The similar names make it worth confirming which page is open.